To confirm that macOS blocked a plain `http://` download of the PAC (proxy auto-configuration) script meant for the sandboxed shell, where task commands such as `curl` execute, search the logs of Claude Desktop on 3P. The refusal cites App Transport Security and is recorded as follows:

```
PAC fetch from … refused: macOS requires https for this address (App Transport Security)
```